**Our Design and Slides switches in the Enterprise Admin Console show Default. Does that keep designs and decks out of imports?**

It doesn't. A **Design** or **Slides** switch whose row reads **Default** sets no key at all. Claude Desktop on third-party (3P) keeps designs out of an import when `artifactsDesignEnabled` is `false` and decks out when `artifactsSlidesEnabled` is `false`, and a missing key has no such effect.

To get a switch to write `false`, do this for each one you want:

1. Turn the switch on.
2. Turn the switch off.
3. Click **Save changes**.

Designs and decks are imported only when `artifactsEnabled` is `true` in the first place.